**Token usage went up after we pointed our coding agent at Claude Opus 5, and the traces show it checking the same work repeatedly. Where does that come from?**

That pattern is over-verification, and it has two typical origins. One is explicit verification wording in your prompt, for example "use a subagent to verify" or "include a final verification step for any non-trivial task." The other is legacy scaffolding in your harness, the code that drives the agent, which adds separate verification steps.

Claude Opus 5 verifies its own work without being told to, so either one stacks extra checking on top of what the model already does. Take out both the prompt instructions and the old scaffolding. You will waste fewer tokens, and quality does not drop.